The custom-connector skill in the Claude for Manufacturing plugin tells Claude, at Tier 4 of its access ladder (a read-only database view or replica), to supply a draft view definition in the same turn that declines direct database access. The draft is a `CREATE VIEW` statement over only the columns the scoped need requires. Each column carries a comment naming the dataset field it maps to. The customer's DBA (database administrator) reviews the definition and owns it.